**Strict tools and output formats in Resumable Messages requests**

A strict tool or an output format narrows where a turn can pause under Resumable Messages, the Claude API beta (header `resumption-2026-10-08`) that continues a long response in a later request. With fewer pause points, such a request may stop and return no resumption token. The client finds this out by seeing no `available` token in `stop_details`. It can't resume at that point, so it checks `stop_reason` and handles the stop from there.